`anthropic.Anthropic()`, called with no arguments in the Python SDK, reads `ANTHROPIC_WEBHOOK_SIGNING_KEY` from the environment. That variable should hold the `whsec_` signing secret of your Claude Managed Agents webhook endpoint, which the beta method `client.beta.webhooks.unwrap()` uses to verify deliveries. The Console displays the secret only when the endpoint is created, so it has to be saved at that moment.

```python
import anthropic

client = anthropic.Anthropic()  # reads ANTHROPIC_WEBHOOK_SIGNING_KEY from env
```